# Repeated requests and error codes: Claude Tag Bundle endpoints compared

The beta Claude Tag organization API manages Bundle Domains, which allow or block requests in sessions that can use a Bundle, and Bundle Targets, which attach a Bundle to a Slack channel or workspace. Its endpoints answer a second, identical request in different ways.

| Endpoint | Request | Result when repeated |
|---|---|---|
| Create Bundle Domain | `POST /v1/organizations/claude_tag/bundles/{bundle_id}/domains` | 409 if the Bundle Domain was stored |
| Attach Bundle | `POST /v1/organizations/claude_tag/bundles/{bundle_id}/targets` | The existing Bundle Target |
| Detach Bundle | `DELETE /v1/organizations/claude_tag/bundles/{bundle_id}/targets/{target_id}` | 404 |

Create Bundle Domain can be resent after a timeout or a 5xx error. A 409 on the retry signals that the Bundle Domain was already stored. Attach Bundle reports no conflict in the matching case: when the Bundle is already attached to the named channel or workspace, the caller simply receives the Bundle Target that exists. Detach Bundle removes a Bundle from a Slack channel or Slack workspace, and detaching a second time returns 404.

Two other error cases concern Bundle Targets. Get Bundle Target, at `GET /v1/organizations/claude_tag/bundles/{bundle_id}/targets/{target_id}`, returns one Bundle Target, but it answers 404 in two situations: when `target_id` belongs to a Bundle Target of a different Bundle, and when the Bundle Target was detached. Attach Bundle returns 400 for a group direct message, which takes no Bundle. Attach Bundle also requires the channel or workspace to be set up beforehand, because the request never sets a channel up.